**Which Claude in Chrome mode has no pauses and no automatic checks?**

Running a browser task with no approval pauses and no automatic review of actions is appropriate only if you completely trust everything the task touches: each action, connector, file, and app. On paid plans, the Claude in Chrome permission mode that works this way is "Skip all approvals." It differs from "Automatically approve," where Claude reviews each action for safety. Connector tools set to "Always ask" are the exception, since Claude is built to ask before each use even in Skip, although a scheduled task may finish without it.